**ThoughtSpot Spotter plugin for Claude: five tools, one of them for dashboards. Correct?**

Yes. The Claude marketplace listing for ThoughtSpot Spotter, the plugin by ThoughtSpot billed as "Your AI data analyst, from question to trusted insights," names five tools, and `create_dashboard` is among them. In the order that the listing gives them, they are:

- `check_connectivity`
- `create_analysis_session`
- `send_session_message`
- `get_session_updates`
- `create_dashboard`

Three of the five have "session" in their names: `create_analysis_session`, `send_session_message` and `get_session_updates`. The remaining two are `check_connectivity`, which opens the list, and `create_dashboard`, which closes it.